Priya is writing a script that files bug reports in her team's Jira Cloud site. The team added its own "Customer impact" box to the issue form, and she needs the identifier that the API uses for it.

The endpoint reference in the jira-api skill, part of the jira plugin in Anthropic's claude-tag-plugins repository, points her to `GET /rest/api/3/field`. It returns every field, both system fields and custom ones, each with `id`, `key`, `name` and `schema`. Custom fields carry identifiers of the form `customfield_NNNNN`, so she matches on `name` and notes that identifier.

To narrow the list, she can use `GET /rest/api/3/field/search`, which takes `query`, `type` (`custom` or `system`) and `orderBy`. `${JIRA_BASE}` below is her site's URL:

```
curl -u "email:api_token" -H "Accept: application/json" \
  "${JIRA_BASE}/rest/api/3/field/search?query=impact&type=custom"
```